**Iterating over `client.messages.batches.results`**

`client.messages.batches.results(batch_id)` yields the results of an ended Claude Message Batch one by one in the Python SDK, streaming the results file in memory-efficient chunks. Each item has a `custom_id`, the identifier you assigned to the request, and a nested `result` whose `type` states the outcome. Branching on `result.result.type` decides how each item is handled.

```python
import anthropic

client = anthropic.Anthropic()
for result in client.messages.batches.results("msgbatch_01HkcTjaV5uDC8jWR4ZsDV8d"):
    match result.result.type:
        case "succeeded":
            print(f"Success! {result.custom_id}")
        case "expired":
            print(f"Request expired {result.custom_id}")
```